The HTTP status is the fallback when an error from the beta Claude Tag API, offered only to Claude Enterprise organizations, carries a code that your handler has no branch for. Keep the unfamiliar code as a plain string and let the status decide what happens next. This default branch is needed because the field that holds the code, `error.details.error_code`, can gain values at any time.